A construction firm is adding forty project managers to its Claude Enterprise organization, on a plan with a finite pool of purchased seats. The developer writing the bulk invitation job has two questions. How does he choose each person's seat level, and will the job buy extra seats if it runs out?

The Admin API's create-invite endpoint, `POST /v1/organizations/invites`, leaves neither action to the job. It accepts no seat or tier parameter. Instead, the seat is assigned automatically from the lowest tier that still has availability, so he can drop the seat column from his input file.

The endpoint also never purchases a seat. If none is free, the request fails with a 400 error. His job should handle that response and report who was left uninvited. Each pending invite consumes a seat, so the pool shrinks as the job works through its list.